**`match.claims` in the `prod-deploy-pipeline` federation rule**

`match.claims` holds exact-match `{claim: value}` pairs that a verified JWT's top-level claims must satisfy before a Claude API federation rule applies. In the Create Federation Rule example named `prod-deploy-pipeline`, four pairs narrow the rule. `event_name` must be `push`, `ref` must be `refs/heads/main`, and `repository_id` and `repository_owner_id` must equal given values. Together they confine the rule to pushes on the main branch of a single repository.

```json
"match": {
  "claims": {
    "event_name": "push",
    "ref": "refs/heads/main",
    "repository_id": "123456789",
    "repository_owner_id": "987654321"
  }
}
```